Developers who want local coding sessions in a desktop app need an owner's help if their Claude Enterprise organization uses customer-managed encryption keys (CMEK). The owner opens **Organization settings** in claude.ai, goes to claude.ai/admin-settings/claude-code, and switches on Claude Code Desktop, which CMEK leaves disabled by default. That change covers local sessions. The team's pull requests still get no run from Code Review, which CMEK turns off.